**Q: How do I get people into a Tracy AI Interviewer interview, and could it email someone before I've checked the list?**

There are two ways to bring participants in with Qode's Tracy AI Interviewer plugin for Claude. You can invite them by email, or you can turn on a public link and post it anywhere you like. On your second question: Tracy AI Interviewer shows you a preview of who will receive what before it sends anything, and it acts only after you confirm. As the host, the person who set up the interview, you get to check the recipients and what they will receive before anything goes out.